Two tickets reach Samir's queue at an engineering consultancy on the same day. One surveyor's long task stopped with `This conversation is too long to continue. Start a new session, or remove some tools to free up space.` Another's stopped with a card titled `Your context window is full`. Both use Claude Desktop on third-party (3P) with the same LLM gateway, and Samir wonders whether he has two problems.

He checks versions. On Claude Desktop versions earlier than 2.37337, a task shows the "too long to continue" wording for the same failure that newer versions show as `Your context window is full`. That failure is automatic compaction: the session tried to shorten the conversation by summarizing it, and the summary request failed. The first surveyor has an older build, so Samir investigates both tickets the same way, in the gateway's logs.